A user who is asked for input by an MCP server should always be able to see which server is asking, have their privacy respected, and clearly decline or cancel. Before structured form answers are sent, the user gets to review and change them. Before being taken to an external URL, the user sees the target domain or host and gives consent. The Model Context Protocol's 2026-07-28 specification makes these guarantees mandatory for clients that implement elicitation, in form mode and URL mode respectively, while leaving the actual interface design to each implementation.